**Q: How do I list Confluence pages, newest edits first, and how many can I get per call?**

Call `GET /api/v2/pages` on the Confluence Cloud v2 API. The `confluence-api` skill reference in Anthropic's `claude-tag-plugins` repository lists its parameters as `id` (comma-separated), `space-id`, `status`, `title`, `body-format`, `sort`, `cursor` and `limit`. The maximum `limit` is 250.

`status` takes `current`, `archived`, `deleted` or `trashed`. `sort` takes `id`, `created-date`, `modified-date` or `title`, and a `-` prefix makes the order descending. For the most recently modified current pages at the largest batch size, the request is:

```
GET /api/v2/pages?status=current&sort=-modified-date&limit=250
```